**Q: If my eval score goes up after I restructure my agents, doesn't that already tell me nothing broke?**

No. The baseline step of the skill in Anthropic's single-agent-loop-kit, a starter kit for moving a router-and-subagents system toward one agent loop, says every comparison answers two separate questions: did the change make things better, and did it break something. The score, latency and token numbers answer the first question. The second gets answered only where the eval contains a task placed to notice the break. A higher score can therefore sit beside damage that no task looks at. For that reason the step follows the baseline run with two checks on the eval's coverage, one for chains of agents and one for other likely breaks.